# Code review: a runner start command

This change starts runners (v2.1.260 or later) for a Claude Code self-hosted environment, which is in public beta on Team and Enterprise plans. The team clones repositories with a `checkout` lifecycle hook, and its sessions last up to six hours.

```bash
claude self-hosted-runner \
  --environment-secret-file /etc/claude/environment-secret \
  --base-dir '<writable-dir>' \
  --release-idle-session-min 30 \
  --push-outcome-on-release
```

**Add a backstop.** Some sessions don't count as idle, such as one whose turn waits on an MCP server's `elicitation/create` request. Such a session keeps its slot past the 30 minutes. Add `--kill-session-after-min 480`, which is 8 hours and exceeds the longest expected session. Leave quiet conversations to `--release-idle-session-min`, since the kill flag exists for runaway sessions.

**Know what the limit does.** Reaching it opens a grace window, 15 minutes by default. The runner releases a session that is waiting on its user. If the turn has ended and only background tasks remain, it allows them up to 60 seconds before releasing. A running turn is released once it finishes or next waits on its user, and a session still present when the window ends is terminated. Released sessions resume at the user's next message from a fresh clone, without unpushed work.

**The push flag misses these repositories.** `--push-outcome-on-release` doesn't push repositories checked out by a `checkout` hook, so snapshot them from the `post-session` hook. Uncommitted changes are lost even with the flag. Also confirm that pushes to `claude/*` refs are restricted, because a resuming runner doesn't verify who pushed the branch it fetches.

**Handle manual endings.** Don't rely on the flag's push when someone archives or deletes a session, or releases its runner from the session's menu. The `post-session` hook should push `HEAD` to a rescue branch, including when there is nothing uncommitted.